**Sizing a Claude Sonnet 5.6 upgrade for sprint planning**

*Before I estimate the ticket, I want to know how big the move to Claude Sonnet 5.6 is for our codebase. Do I have to audit it all by hand?*

Claude can do the check with a `/claude-api` command. This one asks for a list of what would break and tells Claude to leave the code untouched:

```text
/claude-api list what breaks moving to claude-sonnet-5-6. Don’t edit code.
```

Use the resulting list for your estimate. When the work is scheduled, a second command has Claude migrate the existing project:

```text
/claude-api migrate this project to claude-sonnet-5-6
```

The first command only reports, and the second performs the move to `claude-sonnet-5-6`.